Someone maintaining an advisory firm's Claude setup asks why Claude doesn't simply copy the image text out of a tool result and paste it into a file when an advisor wants a cited page saved.

The CAIS rules in the Claude for Financial Advisors plugin forbid that approach. The tool `render_citation_page` returns each cited page as a JPEG held in a field named `image_base64`. Claude is told to save a page only with a tool that writes the file from the result itself, never by retyping the `image_base64` value. The rules give two reasons: a retyped copy comes out corrupt, and a page can run to two million characters. Where Claude has no way to show the page or save it from the result, it is told to say so and give the citation and session link.